**Q: A colleague told me the cheaper setup for anthropics/riv2025-long-horizon-coding-agent-demo comes to around half the default bill. True?**

By the estimates in its infrastructure README, yes. The README of this archived re:Invent 2025 demo put the optimized configuration (1 vCPU, 4 GB of memory, Spot) at about $53 per month, against about $105 for the default configuration (2 vCPU, 8 GB). In the optimized breakdown, ECS Fargate Spot was ~$35, EFS at 50 GB was ~$15, Backup was ~$2, CloudWatch Logs with 3-day retention was ~$1, and Secrets Manager was ~$0.40. Nearly all of the saving came from compute, since the default Fargate line was ~$85. The EFS, Backup and Secrets Manager estimates were identical in both configurations.